**Worked example: from a suspect lot to Gate 1 in `inspection-to-capa`**

Suppose an inspector pastes notes about a suspect lot and asks Claude to run `inspection-to-capa`, a skill in the Claude for Manufacturing plugin. The skill directs the early steps as follows.

First comes the nonconformance report (NCR), written against a cited requirement with quantity and location. If Claude cannot find the requirement, its instruction is to block and never invent one. Suppose parts turned up in only two of the five containment locations. The other three are still addressed, even at zero quantity, because a location left out reads as "none there" rather than "not checked."

The history search (step 3) runs as the NCR is written, without anyone asking, since the moment of detection is the only moment anyone is looking. Suppose it finds the same problem under a closed CAPA, meaning a corrective action already finished. The skill treats that as materially different from a first occurrence, and it calls whether the earlier fix held the highest-value single line in the chain.

At step 2 the member skill `ncr-writeup` writes a row, keyed `<site>_<ncr_ref>`, to the Quality Register, the command-center page of open corrective actions. The second member, `root-cause-capa`, adds the 8D report's fields under the same key at step 6. The chain writes no row itself, so a run leaves one row, and the register is reported once, at the end.

Now the chain announces its pause: "Paused at Gate 1, after step 2. The NCR is a draft. A quality owner confirms four things before step 4 — the finding, the cited requirement, the suspect scope, and the containment plan." Had the citation been missing, supplying it would not have released the chain. Only the owner's confirmation does that. The history search is unaffected by the pause because it belongs to the NCR.